**Q: I'm adding an entry to Anthropic's claude-code-playground repo. Is there a standard README I should start from, or do I write one from scratch?**

Start from the template. The anthropics/claude-code-playground repository on GitHub keeps one at `_template/README.md`. Its instructions to entry authors are to copy the file into the entry's own folder under the name README.md, fill in every section, and delete the comments that guide the writing. Before opening a pull request, the author also works through PREFLIGHT.md. Keep in mind that the repository is maintained by the Anthropic DevRel team, and its root README says it is not accepting outside contributions yet: issues and pull requests from outside Anthropic may be closed without review.